Someone reading the result of an NDA screen finds the basics at the top: whether the non-disclosure agreement was classified GREEN, YELLOW or RED, who the parties are, and whether it is Mutual, Unilateral (disclosing) or Unilateral (receiving). The same header states the term, the governing law, and whether the review rested on a Playbook or on Default Standards. These fields open the "NDA Triage Report", which Claude is told to produce in Step 5 of `/triage-nda`, a skill in the Legal plugin of Anthropic's knowledge-work-plugins repository on GitHub.